A quote that is nearly right does more harm than a paraphrase, one Claude skill for litigators argues: it misstates the record, it can draw sanctions if filed, and someone will catch it. Quotation marks are therefore reserved for cases where the exact passage is in front of the drafter and can be cited, whether the words belong to opposing counsel, a witness, the court or a record document. Memory or a summary is not enough. This is the verbatim-quote rule of `brief-section-drafter`, in the litigation-legal plugin of Anthropic's claude-for-legal repository.